**Finding the exact scopes before building on Zoom Scheduler**

Before implementing a call to a Zoom Scheduler API endpoint, a developer should look up that operation's page on the Zoom API Hub and read the exact scopes listed there. The reason is that each operation defines its own scope names, and those names are often granular. This guidance appears in the notes of `references/scheduler.md`, the Scheduler reference in the Zoom plugin for Claude from anthropics/knowledge-work-plugins.